Organization Admin rights and a work email are what an applicant brings to Enterprise Frontier Safeguards (EFS, in beta) on Claude Platform. The role is required in the organization that applies and in each organization already linked to it in the Verification Portal, Anthropic's site for applying to programs. The sign-in must use a work email address on the company's domain. An individual account can't apply.